Claude's effort setting changes how Claude Fable 5 works. At higher effort, Anthropic says, the model plans more before it kicks off a job and checks in more throughout its run, and Anthropic advises keeping effort higher for complex or multi-step projects that Claude should complete from beginning to end. Lower effort gives a faster response. Anthropic suggests considering it for tasks that need frontier judgment but not deep exploration, such as agentic runs made of many easy steps or work whose result is easy for Claude to check.